A piano teacher, Tomás, has a nephew building his booking site. When a student books a lesson, Tomás wants them to click once and land in the Zoom app or in Zoom's browser version. He has no wish to show the video call on his own website.

The meeting-links guide in the Zoom plugin for Claude, a partner-built plugin in Anthropic's knowledge-work-plugins repository, recommends the `join_url` for this. The `join_url` is the meeting link from Zoom's REST API. The guide gives two conditions for choosing it: you are sending a user to the Zoom client or Zoom web client, and you do not need embedded UI inside your application.

Both conditions hold for Tomás. His nephew creates the meeting through the REST API and gives the student the `join_url`, with no Meeting SDK embedding involved.